A nurse asks a patient with recurring bad spells to keep a diary so that they can work out the cause together. At the next visit the diary has three entries, and she suspects the patient has left some things unsaid.

The Claude customer case study on Juno, an AI health assistant for chronic illness, describes this as the problem Juno addresses. People often manage several symptoms a day, many correlated with environmental factors, so finding what drives a flare-up means tracking everything. Most people won't keep a manual log. They also tend to be less than fully candid with professionals, leaving out what feels embarrassing or beside the point. As a result, those with the most to gain from pattern detection are often the least likely to produce the data it needs. Juno instead reads symptoms from daily conversation.